To playtest a platform game, an indie studio lets Claude walk the character by keeping an arrow key pressed. The developer adds `hold_key` to his driver, the class that operates the desktop, and now the object won't even construct.

This is intended behavior in the beta computer toolset of the Claude Python and TypeScript SDKs. Any driver implementing `type`, `key`, or `hold_key` needs a `confirm` callable, a function that approves or refuses each call. With none supplied, the constructor raises a configuration error. The one exception is when `configs` turns those tools off, which wouldn't help here because the playtest depends on the keyboard. He passes a callable:

```typescript
// MyDesktop is his driver, display his desktop object,
// askUser his own prompt function.
const desktop = new MyDesktop(display, {
  confirm: (ctx) => askUser(`Allow the "${ctx.member}" tool?`)
});
```

That version asks a person before every call the driver runs.